The **Errors** tab of Claude Code's `/plugin` panel lists load failures, and it can show the reserved-name refusal for a marketplace you did not add by command. An example begins `Cannot add marketplace "constructor": Claude Code reserves this name and cannot register a marketplace under it` (the wording used from v2.1.296). It lands there when Claude Code tries at startup to add a marketplace with a reserved name, and the add fails just as a manual one would. The startup attempt comes from a settings file that declares the marketplace under `extraKnownMarketplaces`.